Connecting Zoom Team Chat to an outside service is shown in three official Zoom samples, according to the repository list in the partner-built Zoom plugin for Claude (Anthropic's `knowledge-work-plugins` repository). An integration with Oracle ERP is in `zoom-erp-chatbot-sample`. Snowflake together with Cortex is covered by `zoom-teams-chat-snowflake-sample`. A search bot built on Cerebras and Exa is published as `Zoom-Chat-Neural-Search-Assistant-Sample`.